The `provider=` log line with `msg="upstream credential resolved"` reports that a self-hosted Claude Managed Agents server found a credential for its inference provider, the service that receives its model calls. Look for it after you change the settings and restart your servers. For Amazon Bedrock it reads:

```text
level=INFO msg="upstream credential resolved" provider=bedrock
```

The line covers the credential only and is no proof that your account has a model enabled. If a model is missing, the first turn that uses it produces a `session.error`.